The Orshot connector, at https://mcp.orshot.com/mcp, is what the Orshot plugin in the Claude marketplace works with. A user adds this connector and signs in to it. Once that is done, the plugin's skills can design, render and post content, which for Orshot means videos, social posts, carousels, ads and PDFs made from Orshot templates.